**Q: When I create an agent with `/claude-api managed-agents-onboard`, what permissions do its tools get if I don't specify anything? And can I have them just run?**

Claude Code 2.1.318 (November 4, 2026) changed the default to the `auto` permission policy, which is labeled "Judge risky actions". The `/claude-api managed-agents-onboard` command gives that policy to a new agent's built-in tools, and also to the MCP tools of a quickstart template. The change made the command match the Claude Console.

To opt out of the `auto` default, say "run without asking" while using the command. If you say nothing about permissions, expect `auto` on the built-in tools and on any MCP tools that come from a quickstart template.